A platform engineer at an online grocery builds a page showing what each API key has been doing. He expects everything done with an Admin API key to carry one label, yet he finds two. The Compliance API Activity Feed labels the performer of each activity with `actor.type`, and two values involve keys.

`api_actor` marks a request to the Claude API or the Compliance API made with a customer-issued API key. Its fields are `api_key_id`, `ip_address` and `user_agent`. Compliance API calls produce this type whether the caller used a Compliance Access Key or an Admin API key.

`admin_api_key_actor` appears when an organization admin used an Admin API key to manage users, invites, workspaces or API keys. It carries `admin_api_key_id`, `ip_address` and `user_agent`.

An Admin API key therefore shows as `api_actor` when calling the Compliance API and as `admin_api_key_actor` when managing a workspace, so the page should read both types.